**Locating a file by its kind**

When browsing a Claude Platform bucket that receives Transcripts and Safety Cases through Enterprise Frontier Safeguards (EFS, beta), the kind of file tells you where to look:

- A Transcript, written by Anthropic: `transcripts/`
- A Safety Case file, also written by Anthropic: `review-cases/`, `review-summaries/`, or `review-notices/`
- A response, written by your team: `review-responses/`

None of these files stays indefinitely. Each expires once its configured number of days has passed, because the setup file from the Claude Console includes lifecycle rules for all of them.